Over $60,000 in additional revenue is what Belasante generated from Claude-based product suggestions, Anthropic's customer story reports. The capability takes a vague request, searches thousands of products and returns personalized matches. For a shopper on an RC toy website wanting something for an eight-year-old niece, Tidio CTO Marcin Gwizdała said Claude, version unspecified, can check age-appropriateness and recommend products in six to nine seconds. Belasante is a Tidio customer, and the feature is Tidio's Product Recommendation Engine.